**Support thread: using keep-tail compaction with a different model or cloud**

**Developer:** The examples of keep-tail compaction that I have seen use `claude-opus-5-6`. I want older turns summarized and my latest turns sent verbatim, but my app runs on Claude Sonnet 4.6. Is that possible?

**Support:** Yes. `claude-sonnet-4-6` is on the supported list for this beta, as are `claude-sonnet-5`, `claude-sonnet-5-5` and `claude-sonnet-5-6`. For Opus, the list has `claude-opus-4-6`, `claude-opus-4-7`, `claude-opus-4-8`, `claude-opus-5`, `claude-opus-5-5` and `claude-opus-5-6`. The only Haiku entry is `claude-haiku-5-5`. The remainder are `claude-fable-5`, `claude-fable-5-1`, `claude-fable-5-2`, `claude-mythos-preview`, `claude-mythos-5`, `claude-mythos-5-1` and `claude-mythos-5-2`.

**Developer:** What do I add to the request?

**Support:** Put only the older messages in `messages` and add this field:

```json
"compaction": { "type": "summarize" }
```

In the Python SDK, the equivalent argument is `compaction={"type": "summarize"}`. Send the beta header `compact-2026-09-04` with that request, and again with the request that continues after the returned summary block.

**Developer:** We might move off the Claude API later. Where else does it work?

**Support:** It is also in beta on Microsoft Foundry, Claude Models on Google Cloud (Google managed), Claude Platform on AWS, Amazon Bedrock and Amazon Bedrock (bedrock-runtime), which makes six platforms counting the Claude API. Check your model against the target platform, because the lists vary. Claude Sonnet 4.6 appears for Amazon Bedrock (bedrock-runtime) but not for Amazon Bedrock.

**Developer:** Is anything different about bedrock-runtime?

**Support:** There you use the InvokeModel API, and the beta is sent in the request body.